Two engineers on an inventory-forecasting product disagree about boundaries. One wants the Java service to define and modify its AI agent whenever it needs to. The other thinks the service should only put the agent to work, with definitions changed elsewhere.

For Claude Managed Agents (beta), the recommended split matches the second view and has names for both halves. The control plane is creating and updating agents and environments, and the Anthropic CLI, `ant`, owns it: definitions live in version-controlled files synced with `ant apply`. The data plane is creating sessions with the stored agent ID, and application code owns that.

In practice, a change to the forecasting agent's system prompt is a file edit followed by `ant apply`. A new forecast run is a call from the Anthropic Java SDK to `client.beta().sessions().create`, passing the agent ID that the service has stored.